**Q: Is there a concrete number for what ordinary tool calling costs on a data-heavy task? I want a baseline before I try Programmatic Tool Calling.**

The Claude Cookbook tutorial on Programmatic Tool Calling (PTC), published November 24, 2025, measured one. PTC lets Claude write code that calls tools inside the code execution environment, and the tutorial first ran a Python agent without it. That baseline agent used `claude-sonnet-4-6` with traditional tool calling on a mock team expense API, looking for engineers who exceeded their Q3 travel budget.

It found the three engineers over the standard $5,000 limit: Alice Chen, Carol White and Grace Taylor. Getting there took 4 API calls, 110,473 total tokens and 35.38 seconds. The answer was right, but the token bill was large.